Every Friday, Daniel colors the rows of a spreadsheet by hand to show which of his customers are happy and which are drifting. As a customer success manager, he then stares at the colors and tries to decide what to do about them next. The ritual takes most of a morning.

Claude Cowork has an example task for this, called account tracking. It reports account health in green/yellow/red, along with this week's two moves. That covers both halves of Daniel's routine: the status rating and the short list of actions. In Cowork, he briefs Claude on the task, gives it context about the account, and steps away. When he comes back, the health rating and the two moves are ready for his review.